**`inferenceFoundryAuthFlow` and `microsoftAuthBroker` in Claude Desktop**

`inferenceFoundryAuthFlow` selects the Entra ID sign-in flow, and `microsoftAuthBroker` controls the Microsoft 365 native sign-in broker. Both are enum MDM keys, for plist or registry deployment, added in Claude Desktop v1.19367.0 on 2026-07-07. In that release the first took `device-code` or `browser` and mapped to the JSON path `inference.credential.authFlow`. The second took `auto` or `disabled` and mapped to `authentication.microsoftAuthBroker`.

```json
{
  "inference": {
    "credential": {
      "authFlow": "device-code"
    }
  },
  "authentication": {
    "microsoftAuthBroker": "auto"
  }
}
```